A financial advisor who wants prepared workflows in Claude Cowork, fed by live data from the firm's existing tools, can find them in a plugin on the Claude marketplace. Third-party connectors supply the link between those workflows and the software that the firm already runs. The plugin that packages these ready-to-run workflows is named Claude for Financial Advisors, and its listing states that it is not investment, legal, or tax advice.